A restaurant group's back-office agent on Claude Sonnet 5 checks stock and staff rotas through two outside tool servers, which other teams maintain. In a trial on Claude Opus 5.6, the API rejects one of those servers.

The agent uses the MCP connector, through which Messages API requests reach tools on MCP servers. Migrating to Claude Opus 5.6 adds two related steps:

1. Pin the MCP tool lists if you use the MCP connector. Pinning is a beta feature.
2. Rename any MCP server that the API rejects, which is the fix for the trial's failure.

Both steps apply to code coming from Claude Opus 5.5, 5, 4.8, 4.7, 4.6, 4.5, 4.1, Claude Sonnet 5.5, or Claude Sonnet 5. Where a step changes `tools`, apply it in new conversations; a running one might need its failing blocks dropped.